**The `format` prompt and the `edit_document` tool**

The `format` prompt, a Claude Academy example written in Python for a document server, shows that a Model Context Protocol (MCP) prompt can direct Claude to the server's own tools. It takes a document ID, asks Claude to reformat that document in markdown with headers, bullet points and tables as necessary, and names the `edit_document` tool for making the edit. Its text includes these instructions:

```
Add in headers, bullet points, tables, etc as necessary. Feel free to add in structure.
Use the 'edit_document' tool to edit the document.
```